A 1M token context window and up to 128k output tokens were the limits of the Opus model that arrived on September 22, 2026. Built for agentic coding and knowledge work that runs for a long time, it launched on Claude in Microsoft Foundry, Claude Models on Google Cloud (Google managed), Claude Platform on AWS, Claude in Amazon Bedrock, and the Claude API. The model is Claude Opus 5.5, requested as `claude-opus-5-5`.